**Q: I assumed that telling my Claude Opus 5.5 agent to hurry and showing it a timer would be the biggest speedup available. Does it beat just turning effort down?**

Not on savings. In Anthropic's measurements, lowering the effort level to `low` saved more time and more cost than the two time-related changes, which are telling the agent that time matters and showing it the elapsed time on every request. The `low` setting also lost more score.

That makes the elapsed-time approach the milder trade of the two. For reference, it cut a single Claude Opus 5.5 agent's time at `medium` effort by 47% and its cost by 60% on the median DRACO research task, for an average score 4.1 points lower. Test both options on your tasks to see which loss you can accept.